**After allowing a new host for agent sandboxes**

Suppose an agent on a self-hosted Claude Managed Agents server needs a new host, for a download or for an environment variable credential, and the egress gateway (the sandboxes' internet proxy) is on. Editing the server's allowed list is followed by an apply step that depends on the deployment. Kubernetes deployments follow the steps for applying a settings file change, while Docker Compose deployments run `docker compose up -d`. The list is the server's `egress.allowed_hostnames` setting, which the Compose stack sets through `CMA_EGRESS__ALLOWED_HOSTNAMES` in `.env`.